A beekeeping-supplies shop's developer has written a loop that tries every secret from an agent's sandbox once, to learn whose account each belongs to. One of those secrets is sent to a `/v1/claude_code/routines/` URL.

That one must come out of the loop. It is a Claude Code routine token, and a valid request with it starts a run. In a Claude Managed Agents (beta) `limited` sandbox migration, the way to find an owner depends on the credential type. A routine token belongs to the claude.ai organization that owns the routine, so the developer switches to that organization and reads the **Organization ID** in claude.ai > Settings > Account, or asks the routine's owner. For any other key, the developer calls the Claude API from outside the sandbox and reads the `anthropic-organization-id` response header.